To enable or disable Claude's Chrome extension across a Team or Enterprise organization, an admin needs only one address, although it has two possible destinations. Some admins arrive at **Browser access** in **Organization settings > Capabilities**, while others arrive at **Organization settings > Claude in Chrome**, and the organization's layout decides which. Both places hold the on/off control. The link that reaches them is the Claude in Chrome settings link, `claude.ai/admin-settings/browser-extension`.